**What's the cleanup order after deploying with the wrong `RoleDigest`? It was this bucket's first deploy.**

Verify the timing before deleting anything. This applies when **Test setup** for Enterprise Frontier Safeguards (beta) reports "Anthropic could not assume the verify role" and you changed `RoleDigest` in the CloudFormation command. In the AWS CloudFormation console, open the stack whose deploy succeeded and read **Created time** on **Stack info**. If it matches your first deploy for this bucket:

1. Delete the stack. Its bucket and KMS key stay behind.
2. Delete that unused bucket.
3. Delete any failed stack that has the name in the dialog's command.
4. Run the dialog's command with the dialog's file.

An older **Created time** means these steps don't apply.